**Few-shot examples with images**

Few-shot examples are sample questions with their correct answers, added to a prompt before the real question. The Claude Cookbook's vision best-practices notebook (May 8, 2024), whose code uses `claude-opus-5-5`, states that adding examples improves accuracy on visual tasks as well. It supplies them as earlier turns: a user message with an image and a question, then an assistant message with the answer. The notebook warns that few-shot prompting with images doesn't always work, though it is worth trying on a given use case.